A document control clerk wants a file copy of a defect report and asks why the whole text also appears in the chat. The `ncr-writeup` skill in Claude for Manufacturing requires every document it produces, such as the nonconformance report, to be printed in full in the reply. The person reads the reply, so a document that exists only on disk has been neither seen nor checked. An extra copy may be saved as Word or Excel, never `.txt`, but a file cannot replace the reply.

Records and approvals have their own rules. A record handed to another skill is saved and summarised rather than pasted as raw YAML. The name on an approval is asked for and never taken from the account, so the clerk's login does not become the approver's name.